**When two things in a repository share the steward name**

Turning off Claude Code's built-in `/steward` to keep your own command may not be the last step. If the repository carries a steward skill file as well, find out whether that file or your command is the one that runs. This applies when your command is named `steward` and the file exists at `.claude/skills/steward/SKILL.md`, a file you shouldn't modify.